`computer_toolset_20260801` is the toolset to declare for computer use on Claude Opus 5.6. A Messages API request that declares an earlier tool version instead can return a 400 error. The toolset also changes the agent loop for code coming from Claude Opus 5, 4.8, 4.7, 4.6, 4.5, or 4.1, or from Claude Sonnet 5, so those migrations involve more than the declaration.